Dynamic context injection is one of the features that Claude Code adds on top of the Agent Skills open standard, and it is used in the body of a `SKILL.md` file. Like other body features specific to Claude Code, it doesn't function in claude.ai chat or through the API. This limit is separate from the frontmatter rule: a skill can restrict its frontmatter to the six spec fields and still contain body features that work only in Claude Code.